**`deniedMcpServers` name entries**

`deniedMcpServers` is the Claude Code setting for denying MCP servers, and its entries can identify a target by name or by URL. Version 2.1.330 narrowed what a name entry does: it hides only the claude.ai connector with that name. Other connectors at the same URL are no longer hidden by it. To block all of them, deny the connector's exact URL.